**Which token numbers to report when asking for more throughput**

A developer of a recipe assistant needs more capacity for the dinnertime rush. The only figure at hand is yesterday's total token count, much of it a long instruction block read from the cache. The assistant uses two models on Claude Models on Google Cloud (Anthropic managed).

That total is the wrong number for the **Request higher limits** form on the Claude Console **Rate limits** page. **Peak tokens per minute** takes peak **Input** and **Output** tokens, not daily totals, so the busiest minute is what matters. **Input** should leave out tokens read from the cache, because for most models they don't count toward input-token limits.

The numbers entered apply to each model chosen under **Which models?**. If one model needs different numbers, the developer adds them in **What are you building, and why do you need higher limits?**. Rough estimates are fine.